An IT lead, Daniel, is asked who is consuming the most tokens: employees, automated services or bare keys. He has been guessing from team calendars.

The Claude API's Get Token Usage By Dimension endpoint (beta; `read:analytics` or Admin API key) answers this when grouped by identity:

```
GET /v1/organizations/analytics/usage?starting_at=2026-04-01T00:00:00Z&group_by[]=actor
```

Each row's `group.actor` follows a fixed order of precedence. It is the user if one is attributed, otherwise the service account, otherwise the federated (cloud-platform) identity, and otherwise the API key.

Daniel should expect null values in three cases. Usage with no attributable identity has a null actor. So does the usage of users and federated identities when the reader is a member who can see only some workspaces. Distinct identities that the server cannot render also read null, each in its own row, so a response can contain several null rows.